A nurse who runs a small clinic's website wants an AI model to turn appointment notes into friendly reminder messages. She knows exactly what the messages should say, but she has no idea how to write the instructions that a model follows.

The prompt generator in the Anthropic Console, the developer console, addresses this. Anthropic announced it on May 20, 2024. A user describes what they want to achieve, and Claude writes a production-ready prompt template for that goal. To do so, Claude applies prompt engineering techniques such as chain-of-thought reasoning, which means giving the model time and space to collect its thoughts before it answers. The stated aim is a prompt that is effective, precise and reliable.

For the nurse, the starting step is to open the Anthropic Console and describe the reminder task in her own words.